**Letting users bring claude.ai/design work into Claude**

Work that leaves standalone Claude Design for Claude, whether a project or a design system, turns into an artifact on arrival. To allow that move, an admin of a Team or Enterprise organization leaves both Artifacts and the Design systems template enabled. The organization-level settings aren't enough on an Enterprise plan that uses custom roles, where the role assigned to each user must include both too.